**Authentication for Retrieve a Credential on Google Cloud (Anthropic managed, beta)**

On Google Cloud (Anthropic managed), the curl call for Retrieve a Credential, which fetches one vault credential, sends a bearer token printed by `gcloud auth application-default print-access-token`. The token goes in the `Authorization` header, next to the version header and the beta header:

```bash
curl https://claude.googleapis.com/v1/projects/$ANTHROPIC_GOOGLE_CLOUD_PROJECT/locations/global/workspaces/$ANTHROPIC_GOOGLE_CLOUD_WORKSPACE_ID/invoke/v1/vaults/$VAULT_ID/credentials/$CREDENTIAL_ID \
    -H 'anthropic-version: 2026-10-21' \
    -H 'anthropic-beta: managed-agents-2026-04-01' \
    -H "Authorization: Bearer $(gcloud auth application-default print-access-token)"
```